A bedtime-story app sends Claude short prompts and gets long stories back. Its developer expected a single "limit" number per model family and designed a database column for it, but the response holds several numbers.

In the Rate Limits API, each entry is a rate limit group, and its configured numbers sit in a `limits` list of `{type, value}` pairs. `type` names the limiter and `value` is the limit configured for it. One example model group looks like this:

```json
"limits": [
  { "type": "requests_per_minute", "value": 4000 },
  { "type": "input_tokens_per_minute", "value": 10000000 },
  { "type": "output_tokens_per_minute", "value": 800000 }
]
```

Since stories are output-heavy, `output_tokens_per_minute` is the pair to watch. Storing one row per pair fits better than a single column, because groups can carry other limiter types: a Message Batches API entry, for example, can hold `enqueued_batch_requests`.